Large charged patches are a recognised warning of non-specific binding and clearance problems in antibodies, but the warning has not been tested for de novo miniproteins. It still gives a reason to examine any design that exceeds all reference proteins in its share of charged residues, or in how large a positively or negatively charged surface region it carries. Those two cases are the charge signals singled out as deserving a look by the binder-gauntlet back-tests page in Anthropic's anthropics/life-sciences GitHub repository.